# How to Identify a Household's Schwab Accounts in Claude for Financial Advisors

Claude for Financial Advisors is Anthropic's plugin of Claude Cowork workflows for advisors, published on GitHub as anthropics/claude-for-financial-advisors. Its file `providers/schwab/read-accounts.md` holds the rules for reading Schwab, a custodian. A read can pull accounts, balances, positions, tax lots, gains, transactions, money movement or alerts. The file addresses only what is particular to Schwab's answers. The fields a read fills and the status it returns come from the read's own instructions.

**Step 1: Search by person.** Call `schwab-as-list-account-owners` with the name of each household member. It reports each person's `role`, which separates an owner from someone who only has authority over the account. `schwab-as-list-accounts` also accepts a name but gives no role. Return every account holder with the role Schwab gives.

**Step 2: Use the key, not the mask.** Each account arrives as a masked number such as `****1234` along with an `accountKey`. Any tool that takes an account expects the key, and the masked number is not a valid input. The key is good for the current conversation only and must never be returned in a field.

**Step 3: Fetch the date opened.** The owners tool returns only `linkedToMasterDate`, the day the account was linked to the firm's master account. The opening date is `establishedDate`, so read it from `schwab-as-list-accounts`. `schwab-as-list-profiles` returns it too.

**Step 4: Check that the read is complete.** Some lists arrive one page at a time. Read every page before filling a field from the list, and record any unreadable page in `notes`. Tools that take several accounts put the ones they couldn't read under `invalidAccounts`. Name those in `notes` by masked number, and never fill their fields from a different account.